**Q: I made one edit to our telemetry destination, swapping a couple of workspaces on its list, and several entries turned up in the compliance feed. Am I seeing duplicates?**

Those are different activity types describing the same edit. The Claude Compliance API feed (`GET /v1/compliance/activities`) logs `platform_telemetry_destination_updated` when a telemetry destination's configuration is updated. That includes state changes and changes of workspace scope, meaning either the scope type (`"all"`, `"include"` or `"exclude"`) or the workspace list changed through an update's `workspace_ids`.

In addition, the workspaces that the update took off the list are recorded as workspace_removed activities, and the ones it put on the list are recorded as workspace_added activities. Expect the updated activity and the workspace activities together, and account for that if you count configuration changes.